# Glossary for thinking titles on Claude Platform

**Thinking title.** A brief line of status text, streamed while Claude reasons, that names the task in hand. Titles replace the summary inside each thinking block, so one request receives either titles or summaries.

**Beta header.** A value sent with a request to unlock experimental features and new model capabilities before they join the standard API. Thinking titles are switched on in this way.

**`thinking-display-titles-2026-12-01`.** The beta header that thinking titles require on each request. The feature is in beta and is offered on select models. A request that asks for `"titles"` without this header returns a 400 error.

**`thinking.display`.** The Messages API setting that requests titles when its value is `"titles"`. The request has to stream. When it cannot get titles, for example because it does not stream, the API handles `"titles"` as `"omitted"`.

**Messages API.** The single API that offers thinking titles.

**Managed Agents.** A Claude Platform product on which titles are unavailable. An agent has no `thinking` field, which leaves no display setting to change. Session events are the way to follow an agent's progress.

**Zero data retention (ZDR).** A data-handling category for which thinking titles are eligible, with restrictions that apply to Covered Models.

**HIPAA eligibility.** A separate category, and one that thinking titles do not meet. Being ZDR eligible does not make the feature HIPAA eligible.

**`/v1/messages` with `display: "titles"`.** The endpoint and setting to which those two data-handling statuses apply.